Side-by-side trials at a veterinary clinic chain produced an odd result. The developer who maintains the appointment-reminder writer pointed her OpenAI SDK client at `https://api.anthropic.com/v1/`, switched the model to `claude-opus-5-6`, and left untouched a prompt she had revised dozens of times against OpenAI models. She wondered whether the comparison was fair.

A prompt that has been adjusted that heavily is likely well-tuned to OpenAI in particular. When testing Claude through the OpenAI SDK compatibility layer, which lets an official OpenAI SDK call the Claude API, consider reworking such a prompt for Claude. Anthropic's Prompting best practices guide is the resource for that rewrite. The layer exists primarily for testing and comparing model capabilities, so she would rework the reminder prompt with that guide and then run her comparison again.